A job-board company is adding a salary-trend report builder next to its existing résumé formatter. The new service should have different Claude API access, and the quickest idea on the table is to widen the formatter's login configuration so that it covers both.

Both services get SPIFFE IDs from Idira Secure Workload Access (SWA) and authenticate with Workload Identity Federation. A federation rule matches a workload's identity and targets the Anthropic service account that the workload acts as. Use one rule for each Anthropic service account, which here means creating a new rule and a new service account for the report builder.

In the Claude Console, open the Workload identity page and click **Connect workload**, or use the Admin API. Set the new rule's `subject_prefix` to the report builder's full SPIFFE ID and `target.service_account_id` to the new account.